Suppose a plugin's files have been corrected in a Git repository, but no new version has appeared yet. The version is created when the marketplace next synchronizes with the repository. An automated job cannot trigger that step through the Claude Plugins API; only claude.ai lets someone who manages the marketplace begin it. This edit-then-synchronize route is how versions are stored for any plugin in a marketplace synchronized from Git.